Anthropic's article "Best practices for prompt engineering for 2026" places prompt engineering, the craft of structuring instructions for AI models, inside a larger practice. It calls prompt engineering the essential building block of context engineering, which it says has become an increasingly important part of working with large language models (LLMs). For Claude 5 generation models, the article adds, prompting is converging with context engineering, a shift it sums up as "less scaffolding, more curation."